**Our `--exec-path` wrapper gives sessions a route to our Agent Proxy, but the Claude Code runner process itself can't reach it. Is there a way past the reachability check?**

Yes, set this in the self-hosted runner's environment:

```
SELF_HOSTED_RUNNER_SKIP_AGENT_PROXY_CHECK=1
```

The runner then starts sessions without checking that it can reach the self-hosted Agent Proxy. It also registers directly, so it needs direct access to the Anthropic API.

Use the variable only when your `--exec-path` program gives sessions something the runner lacks: a route to the proxy, or trust in the proxy's listener certificate. It doesn't remove the proxy dependency. Sessions still need the proxy, and so do HTTPS clones made without `--use-anthropic-git-proxy`. Self-hosted environments are in public beta on Team and Enterprise plans.